Anthropic Sandbox Runtime (srt), on Linux and macOS, judges a write by where it lands once symbolic links have been followed. If a link sits inside an allowed write path but leads out of it, the command gains nothing from it and the write is refused. If a link leads into an allowed write path, it works like any other name for that place.